**No Auto option in my Claude Desktop Code session. On another laptop it reads `Disabled by your organization`. Why?**

Two settings are worth checking, and they apply to both symptoms: the **Auto** row being absent from the permission modes, and the row showing `Disabled by your organization`. First, confirm that `autoModeEnabled`, the key behind the **Allow Auto mode** setting, isn't set to `false`. Turning that setting off removes Auto mode. Second, look at the Claude Code managed settings on that device and make sure they don't set `disableAutoMode`. If you're testing Auto mode checks on an LLM gateway deployment, sort this out first, because the test needs a new Code session running in **Auto** with a model that supports Auto mode.